Tomás coaches a running club and has a members' app in Softr, the AI app builder. The standard page pieces don't show pace charts the way he wants, and he worries that if he keeps tinkering with something custom, a later change might break a version that worked.

The Softr connector for Claude addresses both concerns. Any page of a Softr app can be extended with a custom code block that Claude writes for the user. Tomás explains what the block should do, and Claude writes the code and adds it to the page. Every version of the block is saved, so if a later revision turns out worse, he can roll back to an earlier one.